Knowledge-synthesis, a skill in Anthropic's enterprise-search plugin, treats confidence as low when data is old, the source is informal or signals conflict. Its example answer for Claude in that case, where ~~chat is the placeholder for a connected chat tool, reads:

```
I found a reference to an API migration discussion from three months ago
in ~~chat, but I couldn't find a formal decision document. The information
may be outdated. You might want to check with the team for current status.
```